A QA lead at a contract-management vendor wants to watch Claude sign a user in to the company's connector with no consent screen. She is a regular member of her employer's Claude organization and wonders whether that account is enough.

It isn't. The feature she is checking is Enterprise Managed Auth, which Claude calls auto-connect. Testing it end to end takes a Claude organization on a Team or Enterprise plan, and the tester must be signed in as an Owner or Primary Owner.

She has two routes. She can use her company's organization, with an Owner or Primary Owner running the test, or she can create a Team organization for testing. Until either is ready, developers can point Okta's Cross App Access sandbox (xaa.dev) at the authorization server, which tests the JWT bearer grant and metadata discovery without a Claude organization.